Two people on a game studio's tooling team wrote code for the same asset-export tool. Mei appends content blocks to the conversation by hand to announce that the tool is available, while Jonas calls a runner method when the export server disconnects.

They need to pick one approach. Under the `inline-tools-2026-09-15` beta, a tool change is sent as a message, which avoids the prompt cache miss caused by editing the `tools` param. In the Anthropic Python SDK tool runner, a given tool is managed either with `add_tools()` / `remove_tools()` or with `tool_addition` / `tool_removal` blocks appended by the developer, not both. The team drops the hand-appended blocks for this tool, passes `betas=["inline-tools-2026-09-15"]` and uses the methods:

```py
runner.add_tools(export_asset)     # server connected
runner.remove_tools(export_asset)  # server disconnected
```